`case_id` ties a response file to its Safety Case in Enterprise Frontier Safeguards (beta). A Safety Case is Anthropic's request that your team investigate a set of messages, and a response file answers it without the Safety Cases API. Set `case_id` to the case's `id`, which starts with `rvc_`, and reuse that ID as the file name. The path is `review-responses/<case_id>.json` in Amazon S3 and `<organization ID>/review-responses/<case_id>.json` in Google Cloud Storage. An Amazon S3 example:

```
review-responses/rvc_01Hq3Zt8KpWv5NcR2yLbXs7D.json
```